**Some of our Windows PCs have an old OpenSSH or none at all. What do I install for Claude Desktop, and do existing hosts move over by themselves?**

With `sshClientPath` unset, Claude Desktop needs Microsoft OpenSSH 9.4 or later. Add the **OpenSSH Client** optional feature in Windows and install pending Windows updates, or install [Microsoft's newer build](https://learn.microsoft.com/en-us/troubleshoot/windows-server/system-management-components/upgrade-in-box-openssh-to-latest-openssh-release). Run the version check (`ssh -V`) again, then have the user quit and reopen Claude Desktop.

Existing hosts don't follow automatically. Hosts that the device already connects to stay on Claude Desktop's built-in SSH client by default. To move them to the newly installed client, set `sshTransport` to `system-openssh`, which uses OpenSSH for every host.